**Is it better to forward a user's message instantly or queue it while an agent with async tools is busy calling other tools?**

Queue it, provided the message can wait. On the Claude API, Anthropic recommends a short text that prompts Claude to answer the user, and that text is appended to the answer to a `wait` call. When the message arrives while Claude is calling other tools, there's no wait call to answer, so the text has nowhere to go. On models that support async tools, Claude's reply in that situation often doesn't reach your application.

Hold the message until Claude produces a response that calls only `wait`, or until it ends its turn, and deliver it then.